# Specification: image preflight module for Claude Opus 5.6

This module inspects images before a request goes to the Claude API or a cloud platform. It separates limits that cause rejection from limits that cause downscaling.

**R1. Encoded size.** Measure the base64-encoded size. Refuse anything above 10 MB for the Claude API and Claude Models on Google Cloud (Google managed), or above 5 MB for Amazon Bedrock.

**R2. Absolute dimensions.** Refuse anything larger than 8000x8000 px.

**R3. Large batches.** When a request contains more than 20 images, a tighter dimension limit covers all of them. The module either resizes each image so neither side exceeds 3,000 px or splits the work into requests of 20 or fewer image and document blocks. Both options hold on every platform.

**R4. Error mapping.** An `invalid_request_error` that mentions "many-image requests" indicates a breach of R3. Log the full message, since it states the pixel limit currently in force.

**R5. Native resolution.** Claude Opus 5.6 is in the high-resolution tier with other Claude 4.7 and later models: 2,576 px on the long edge and 4,784 visual tokens (28×28-pixel patches) per image. The module sends no beta header and sets no flag, because the tier applies automatically.

**R6. Toolset images.** Screenshots and zoom images going back to the computer use or browser use toolsets must be resized locally to satisfy R5. The API does not downscale an oversized `tool_result` image for these toolsets; it responds with a validation error.

**R7. Strict mode.** Other images over the R5 limits are downscaled by default. Callers who prefer a failure to an automatic resize set the `transformations` field on the image block, which turns an oversized image into an error.